A backend developer named Tomasz wants to show his agent a scratch folder inside its sandbox. His first drafts of the location are `work/scratch`, then `/work/../scratch`, then `/work/{session_id}`. None of the three fits the rules.

In the beta Create Session request for Claude Managed Agents on Amazon Bedrock (`POST /anthropic/v1/sessions`), a `sandbox_path` resource names a folder or file already in the sandbox. Its required `path` field must be absolute, starting with `/`. It takes up to 1024 printable ASCII characters, allows no ".." segment, and allows no template variable. The `{session_id}` placeholder belongs in the `s3_uri` of S3 resources, not here.

```json
{ "type": "sandbox_path", "path": "/work/scratch" }
```

Nothing is mounted and the path is not checked to exist. The agent needs the `read` tool enabled.